A podcast network summarizes episode transcripts with a shell script. The developer set the Google Cloud project and workspace variables on an old build machine, but the requests appear to be reaching the regular Claude API.

The likely cause is the age of `ant`, the command-line tool for Claude Platform that the script calls. Versions before 1.39.0 ignore the settings for Claude Models on Google Cloud (Anthropic managed), the Anthropic-operated Claude API reached through a Google Cloud project, and may send requests to the Claude API instead.

For this platform, the version to run is the latest `ant`, meaning 1.43.0 or later. The `ant apply` command has its own version requirement. After upgrading, the developer checks that `Google Cloud` is the active credential:

```bash
ant auth status
```